A newly hired data engineer expected to start on AI projects in her first month. Her manager instead assigns her to clean up pipelines and monitoring, and she asks whether serious AI teams really begin there.

At MVB Bank they did. Anthropic's MVB Bank case study says that building automation in-house meant the bank had to trust the results, so Joel Hawks, SVP of AI, Automation, and Data, started by rebuilding MVB's cloud and data infrastructure. The reasoning was that AI is only as reliable as the data behind it. Clean, monitored data lets the bank catch errors early and add automation without adding risk. Governance came next, worked out with Information Security before the first build, and then the "digital workers," reusable automations for routine manual work, most of them built on Claude. Her assignment matches the step Hawks took first.